**Why a Bedrock-backed gateway can receive the full capability set**

A gateway that forwards to Amazon Bedrock or Google Cloud's Agent Platform may still see Claude Code's complete set of capabilities in incoming requests. The cause is the format on the client side: Claude Code sends the whole set whenever it speaks the Anthropic Messages format, whatever sits upstream. The trimmed version, containing only what those two providers accept, is what the gateway gets when Claude Code speaks the Amazon Bedrock format or the Agent Platform format to it.